Rafael builds a fitness-coaching agent on Amazon Bedrock. He remembers calling something "User Preferences" weeks ago and now wants a session to use it, but the label is all he wrote down.

What he needs is the memory store's `id`, and List Memory Stores (Amazon Bedrock), a beta endpoint of the Claude API, returns it. A memory store is a named Managed Agents resource; `name` is only its human-readable label, while `id` is the unique ID used to attach the store to a session. He calls `GET /anthropic/v1/memory_stores`, finds the item by name and copies a value such as `memstore_01Wf3kQ8tZxB2mVr7HcJ4aNd`.

If his config loader validates the value, it should use the full pattern:

```text
^memstore_(local_)?[0-9A-Za-z]{24}$
```

That means the prefix `memstore_`, an optional `local_`, and then exactly 24 letters or digits. A check that omits the optional `local_` part would reject valid IDs.